**A held `wait` call interrupted by a user message**

A held `wait` call, in async tools on the Claude Messages API, is one that your application has left unanswered. When the user sends a message, stop holding and answer it. The user's text goes last in the same message, after any late results. If a call stays running, Anthropic recommends adding a space and this text to the end of the answer's `content`:

```text
If a message from the user follows that you have not answered and it needs a tool call, make that call now. Otherwise write your reply in a response with no call, even if you can only say that the work is still running. Do not call wait in that response.
```